# How to move a Claude Approvals policy from observing to enforcing

A Claude Approvals policy file that contains `mode: observe` makes the **Claude Approvals** check report what its rules would decide without enforcing them. These steps turn enforcement on.

1. **Check the location.** The policy belongs at `.claude/approvals.yml` in the root of the repository. The name `.claude/approvals.yaml` also works, but Approvals reads it only where no `.yml` file exists.

2. **Remove the mode line.** On a branch, delete this line and open a pull request:

   ```yaml
   mode: observe
   ```

3. **Expect the old rules on this pull request.** Approvals evaluates a pull request that edits a policy file with the rules currently on the default branch, not with the edited version.

4. **Merge into the default branch.** Approvals reads policy files from the default branch, so the edit has no effect until it is merged there.

5. **Account for pull requests that are already open.** Pull requests opened after the merge get the new rules. Those that were open beforehand pick them up at their next evaluation. For a few minutes after the merge, Approvals can still read the earlier copy of the file.

6. **Trigger an evaluation where one is wanted immediately.** Post this comment on the open pull request:

   ```text
   @claude approvals rerun
   ```

   The comment makes Approvals evaluate that pull request now.

Steps 3 to 6 apply to any edit of a policy file, not only to the removal of `mode: observe`.